An engineer runs an agent that migrates a large, tangled billing codebase to a new framework. It is the hardest job her team gives Claude Sonnet 5, and she wants to know how far she can turn up the model's capability.

The control is the effort parameter, which trades intelligence against token spend. Claude Sonnet 5 offers five levels: `max`, `xhigh`, `high`, `medium` and `low`, with `high` as the default.

For her migration the choice is `xhigh`, short for extra high, which is the recommended setting for the hardest coding and agentic use cases. One level sits above it. `max` provides absolute maximum capability and places no constraints on token spending.

At `high`, `xhigh` or `max`, she should leave headroom in `max_tokens`, the hard limit on total output, so that Claude Sonnet 5 has room for thinking and tool calls.